Configuration of client-side fallback happens a single time, on the Claude SDK client object. The beta feature is built as SDK middleware, which is code that runs around each request. Because it lives on the client and not on individual calls, the one setting reaches every request that the client sends through the beta Messages methods. A refused request gets retried on the next listed model, and the application contains no retry code of its own.